Worktree creation in Claude Code refuses certain checkouts as of version 2.1.323: those whose `.git` folders are links, and those whose `.git` folders hold hard links. The changelog gives git-new-workdir layouts and `cp -al` copies as examples, and its advice is to use a plain clone.